Seer, the AI debugging agent from the software monitoring platform Sentry, works in two modes. In the background, it finds the root causes of the most actionable bugs and fixes them. It also helps developers in real time. Both kinds of work run on the same Claude Managed Agents infrastructure, Anthropic's suite of APIs for building and deploying cloud-hosted agents.